Claude for Education is Anthropic's industry solution for the education sector. It includes Canvas LTI integration, where LTI stands for Learning Tools Interoperability, and FERPA-compliant data controls, where FERPA is the Family Educational Rights and Privacy Act. An admin deployment guide and end-user FAQs are part of the Claude for Education resources as well.